**Nine parts of a legacy system assessment**

A reader who needs a quick verdict on a legacy system gets it in a 3–4 sentence Executive Summary covering what the system is, its size, its risk and the headline recommendation. Eight more parts follow: System Inventory, Architecture at a Glance, Production Runtime Profile (replaced by "no telemetry available" when there is none), the top 10 Technical Debt items, a CWE table of Security Findings, the top 5 Documentation Gaps, Relative Scale, and Recommended Modernization Pattern. Together they make up `analysis/$system/ASSESSMENT.md`, written by the modernize-assess command of the code-modernization plugin, with `$system` as the system's name.